**How Claude Code picks a way to reach an app**

A shell command goes to Bash. A service for which you have an MCP server goes through that server, which is Claude's first choice. Browser work goes to Claude in Chrome when it has been set up. What remains are the things nothing else can reach: native apps, simulators such as the iOS Simulator, and tools without an API. For those, Claude falls back on its widest-reaching but slowest option, computer use. In the Claude Code CLI this needs macOS 14 or newer and an interactive session, and Team and Enterprise plans have it in public beta.